Growers control vents and irrigation valves through a greenhouse assistant built on the Claude Messages API. To feel responsive, the app opens a valve as soon as Claude's tool call (its request for the app to run a function) finishes streaming, without waiting for the rest of the response.

That timing is risky. Safety classifiers check a response while it streams, and a refusal can arrive after a tool call has already come through. The stream closes normally, and the stop reason shows up only at the end, on `message_delta`. By then the valve would be open on behalf of a refused response.

For any tool that changes something, the app should hold the call until the stop reason has arrived. If `stop_reason` is `"refusal"`, it leaves the valve alone, discards the partial output and shows the grower a message.